Priya, a contract developer, has been asked to automate desk phones, numbers and admin roles for a client's Zoom phone system, and she wants one list of everything she can call. The Zoom plugin in Anthropic's knowledge-work-plugins GitHub repository (`partner-built/zoom-plugin`) has that list: a Zoom Phone API reference at `skills/rest-api/references/phone.md`. It is an endpoint inventory that mirrors Zoom's official API Hub OpenAPI document and uses the base URL `https://api.zoom.us/v2`.

Endpoints are grouped by tag. The groups near Priya's job are Phone Devices (11 operations), Phone Numbers (8), Phone Plans (2), Phone Roles (11), Private Directory (4), Provider Exchange (5) and Provision Templates (5). The file is meant for endpoint discovery and inventory. Scopes are defined per operation, so she checks the API Hub operation page for the exact scopes before implementing anything.